**Streaming output and session flags when dispatching to a self-hosted environment**

Resuming, attaching to, or preconfiguring a session can't be done in the same Claude Code command that dispatches a new cloud session to your own runners. That rules out flags such as `--continue`, `--resume`, `--session-id`, `--teleport` and `--init-only`. The `stream-json` output format is also unavailable for that command, so a script that wants machine-readable output uses `--output-format json`. These limits apply to `--environment`, the dispatch flag for self-hosted environments. It needs Claude Code v2.1.224 or later, and the feature is in public beta for Team and Enterprise plans.